Requests that the Claude API Java SDK assembles on its own already carried a base URL before the release for API version `2026-10-21`, so making that URL mandatory changes nothing for them. The places to check are those where your code creates the request by hand, for example when testing an interceptor. There, a missing base URL makes `build()` throw an `IllegalStateException`. Look for uses of `HttpRequest.builder()` and make sure each chain includes a call like this one:

```java
.baseUrl("https://api.anthropic.com")
```